**Q: What kinds of guardrails make a Claude-based offering non-promptable? Short overview, please.**

There are three groups, all serving limits that your product enforces:

1. **Limits on output.** Claude returns values that your code looks up through structured outputs, or it answers solely from content you control, with each reply checked using citations.
2. **Limits on instructions.** You author all instructions, you defend against instructions hidden in files, transcripts, and web pages, and you connect only the tools and data needed for the task.
3. **Measures that keep those limits working.** You screen requests and replies, look for workarounds, test the limit, monitor it, and fix any gaps.

The first two groups set the boundary, and the third confirms that it holds after launch.